**Briefing: deployment fixes, file by file, in the long-horizon coding agent demo**

These fixes come from LEARNINGS.md in anthropics/riv2025-long-horizon-coding-agent-demo, an archived and unmaintained repository built for AWS re:Invent 2025.

**Makefile.** Silently dropped AgentCore logs are fixed by appending `-DEFAULT` to the log group name in both OTEL (log export) variables, then running `make update-runtime-env`:

```makefile
OTEL_RESOURCE_ATTRIBUTES = \
  service.name=$(AGENT_NAME),\
  aws.log.group.names=/aws/bedrock-agentcore/runtimes/$(AGENT_RUNTIME_ID)-DEFAULT

OTEL_EXPORTER_OTLP_LOGS_HEADERS = \
  x-aws-log-group=/aws/bedrock-agentcore/runtimes/$(AGENT_RUNTIME_ID)-DEFAULT,\
  x-aws-log-stream=runtime-logs,\
  x-aws-metric-namespace=bedrock-agentcore
```

**`issue-poller.yml`.** In the `check-session-health` job, the `aws-actions/configure-aws-credentials@v4` step gains `role-to-assume: ${{ secrets.AWS_AGENTCORE_ROLE_ARN }}` and `role-duration-seconds: 900`. The role that it assumes also needs the `cloudwatch:GetMetricStatistics` and `ssm:GetParameter` permissions.

**`bedrock_entrypoint.py`, prompts.** The env setup block of `run_agent_background()` sets `env['PROJECT_ROOT'] = '/app'`. The subprocess `claude_code.py` then finds its prompts in the Docker image, regardless of whether the target repo includes them. LEARNINGS.md says a root fix remains: `claude_code.py` should default to `/app` instead of the working directory, or the entrypoint should always set `PROJECT_ROOT` explicitly.

**`bedrock_entrypoint.py`, agent state.** A leftover `agent_state.json` on EFS, the storage that persists across container restarts, is now deleted. Under `if not resume_session`, so only for fresh sessions, the code calls `unlink()` on `AGENT_RUNTIME_DIR / "generated-app" / "agent_state.json"` and `AGENT_RUNTIME_DIR / "agent_state.json"`, where they exist, before the background thread starts. `claude_code.py` recreates the file with `desired_state: "continuous"` on startup. Deletion replaced an earlier attempt that called `_set_agent_desired_state("continuous")` ahead of the subprocess. That function can only update an existing file, so it does nothing on fresh EFS or a first-ever run.